**Default output formats in the `ant` CLI**

The default for `--format` in `ant`, the Claude API's command-line tool, depends on the kind of command. Commands that create or modify resources use `auto`, which prints indented JSON. List and retrieve commands open the interactive explorer, a terminal interface for browsing responses, when writing to a terminal, and print indented JSON when piped. Passing `--format` overrides either default:

```bash
ant models retrieve --model-id claude-opus-5-6 --format yaml
```